**I'm new to MCP Apps. What do the copies of a widget actually say to each other so that the old ones can switch off?**

They exchange two message types over a named `BroadcastChannel`, a browser channel that reaches same-origin frames. Each message carries the widget's `instanceId` and its server-minted key: `orderKey`, taken from `createdAt`, and `seq`. Once a widget has its key, its `announce()` function posts `hello` and then `born`:

```ts
const channel = new BroadcastChannel("my-app-cart-supersede");

function announce() {
  channel.postMessage({ type: "hello", instanceId, orderKey, seq });
  channel.postMessage({ type: "born", instanceId, orderKey, seq });
}
```

A sibling in the Claude conversation whose own key is finalized answers a `hello` with its own `born` message from its `onmessage` handler:

```ts
if (msg.type === "hello") {
  channel.postMessage({ type: "born", instanceId, orderKey, seq });
}
```

That reply lets the newcomer learn the keys of copies already loaded.